**Raw HTTP or Microsoft's library for the Entra token: which would you pick?**

*Our AKS app depends on the Azure Identity client library for other things and now needs Claude API access.*

Since the library is already there, use it. Request the token from `DefaultAzureCredential` with the scope `api://<APP_ID>/.default`, where `<APP_ID>` is the client ID of the app registration that represents the Claude API audience. The library reads `AZURE_FEDERATED_TOKEN_FILE`, `AZURE_CLIENT_ID`, and `AZURE_TENANT_ID`, which the workload identity webhook injects into the pod, and performs the Entra exchange itself.

Supply the resulting token through the Anthropic SDK's `identity_token_provider` option (its Python name). The SDK then exchanges it at `POST /v1/oauth/token` and handles refreshes.